**Two keys, two different group lists**

*My teammate and I both list Claude Enterprise groups through the Admin API, and her list is longer. I thought every key saw the same groups?*

Reach depends on the kind of key. Groups belong to your parent organization and every organization under it, not to a single organization. An Admin API key that works across all organizations reaches every group. A key for one organization can hold the group scopes, `read:rbac_groups` and `write:rbac_groups`, and it reaches the groups available to that organization. If your teammate's key works across all organizations and yours is for a single one, her results from `GET /v1/organizations/rbac_groups` can include groups that yours cannot reach.